Fatima's usage dashboard says her cookbook-publishing assistant sends only a handful of input tokens per request, although each request carries a complete manuscript. She suspects that the manuscript is being dropped.

The explanation is prompt caching, which her team enabled by adding `cache_control` to the Claude API requests. With caching, `usage.input_tokens` does not reflect the full prompt size. In the Claude Cookbook's multi-turn example (August 14, 2024, `claude-sonnet-4-5`), it was just 3 on every turn. The roughly 187,000 remaining tokens were reported under `cache_creation_input_tokens` (cache write) or `cache_read_input_tokens` (cache read). Turn 1, for instance, showed 3 input tokens and 187,360 written tokens.

Her dashboard should record all three fields. With the Python SDK, `response` comes from `client.messages.create`:

```python
print(response.usage.input_tokens)
print(getattr(response.usage, "cache_creation_input_tokens", "---"))
print(getattr(response.usage, "cache_read_input_tokens", "---"))
```